**The 7.0 threshold and broken core operations in MCP SDK triage**

A CVSS severity score of 7.0 is the cutoff at which a security vulnerability in a Model Context Protocol (MCP) SDK counts as critical; scores from 7.0 upward correspond to High or Critical severity. A second route to the same rank involves no security score at all: a failure of core functionality that stops basic MCP operations from working. Actionable issues of either kind receive the priority label that the SDK tier requirements treat as a critical bug, `P0`.